Dynamic workflow limits in Claude Managed Agents (beta) govern workflow runs, the jobs an agent starts for work with many pieces. Every one of them is server-set and not configurable. That holds for text lengths as well: run names and phase names are cut to 64 characters, and descriptions to 256. The listed numbers are not the complete set, because the server also limits workflows in other ways.